Claude for Excel, Anthropic's add-in for asking questions about workbooks and editing them inside Excel, does not run on Excel on iPad. The add-in requires support for SharedRuntime, and iPad does not provide that support. Its supported versions are Excel on the web and sufficiently recent builds of Excel on Windows with a Microsoft 365 subscription and Excel on Mac.